# Questions and answers: tools and credentials in the TypeScript MCP client

These answers describe the TypeScript client from the Model Context Protocol (MCP) "Build an MCP client" tutorial, a chatbot that gives Claude access to an MCP server's tools.

**Who picks the tools, and who runs them?**
The client appends your query to the conversation and sends it to Claude with the tool descriptions. Choosing tools, or choosing none, falls to Claude. Running them falls to the client, which executes the calls through the server and sends back the results. The exchange repeats while Claude requests more tools, stopping at the `MAX_TOOL_TURNS` constant at most, and the natural language response is then shown to you.

**Can a client reject a tool because of its name?**
A client can validate names against the tool name format that MCP specifies. Any name that conforms to the format should pass an MCP client's validation.

**A tool reports `Tool execution failed`. Where do I look?**
Verify that the tool's required environment variables are set.

**What about `TypeError`?**
Check that the tool arguments use the correct types.

**Where should the API key live?**
Store it securely in a `.env` file. When the client prints `No ANTHROPIC_API_KEY found`, examine that file and your environment variables.

**The key is set, yet queries end in `BadRequestError`. Why?**
Make sure that you have enough credits to access the Anthropic API.

**Which security habits apply beyond the key?**
An MCP client should validate the responses that servers send, and it should be cautious with tool permissions.